URL whitelisting is a required step for any Zoom App, according to the zoom-apps-sdk skill in the partner-built Zoom plugin from Anthropic's knowledge-work-plugins repository. An app whose domain is not whitelisted will not load in Zoom, and the client displays a blank panel without any error message. To add the domain, go to Zoom Marketplace, open the app and its Feature tab, find Add Allow List under Zoom App, and enter the domain, such as `yourdomain.com` for production or `xxxxx.ngrok.io` for development.